The AngelList plugin for Claude lists several tools besides its document tools and its paired get and list tools, an example pair being `get_firm` and `list_firms`. Four of these additional tools have get names: `get_me`, `get_rolling_fund`, `get_subscription` and `get_vehicle`. Two have list names: `list_assets` and `list_partners`. The plugin is built on AngelList MCP and appears in the Claude marketplace.